To keep a Claude Code session reachable from your phone after you log out of an SSH connection, launch `claude` on the remote machine inside `tmux` or `screen`. The reason lies in how Remote Control works: it depends on the local `claude` process staying alive. Anything that ends that process, including closing its terminal or quitting the Desktop app or VS Code that hosts the session, leaves claude.ai/code and the Claude app with an offline session until it is brought back.